**How can my code tell whether `structured_output` came back empty because Claude declined the request?**

Look at `stop_reason` on the Agent SDK result message. A result can report `subtype: "success"` and still have no validated output, with `structured_output` set to `None` in Python or `undefined` in TypeScript. One cause is that Claude declined the request, and in that case `stop_reason` is `"refusal"`.

```python
if message.structured_output is None and message.stop_reason == "refusal":
    print("Claude declined this request")
```

Treat the missing output as a failure either way. If `stop_reason` isn't `"refusal"`, check the other known cause, which is a schema whose constraints can't be met by any output.